**Equity research formatting compared with global defaults in the S&P Global tear-sheet skill**

S&P Global's tear-sheet skill, in its partner-built plugin within the anthropics/financial-services repository, supports four audience types and applies a global style configuration. The equity research template overrides parts of it. The skill calls this template "the densest tear sheet type" and says it should feel noticeably more compressed than the others, with information chosen over whitespace at every turn.

| Element | Global default | Equity research |
|---|---|---|
| Body text | 9pt | 8.5pt (size: 17) |
| Space before section headers | 12pt | 6pt |

Spacing after rules is 2pt. On the smaller body font, the skill remarks: "Every half-point matters on a one-pager."

Tables within the equity research page also differ from one another. The three-year Financial Summary is the most compressed, with 8pt text (size: 16) and rows 240 DXA high; no template in the skill has tighter spacing. The Valuation Snapshot and Consensus Estimates are set at 8.5pt and placed at the visual center because analysts look at them before anything else.

Bold type marks change. Any metric showing a notable inflection is bolded, for example growth turning positive or a margin expanding or compressing.

One element is shared with other templates. Total Debt, Cash & Equivalents and Net Debt form a two-column Metric | Value sub-table for the most recent fiscal year only, in the format used by the Corp Dev and IB/M&A tear sheets. It sits directly below the Financial Summary with no added spacing. The skill forbids adding those rows to the three-year table, where empty prior-year cells would look like missing data.